**Q: Location of inference: request parameter or not? Need the name, plus any price catch.**

It is a parameter, and its name is `inference_geo`. Anthropic introduced it on February 5, 2026 as part of the Claude Platform's data residency controls, which let a developer specify where model inference runs.

Two conditions came with the US-only option at introduction. First, US-only inference was priced at 1.1x. Second, it was offered for models released after February 1, 2026, so the release date of the model you call decided whether the option applied. A model released on or before that date fell outside the announced US-only offer.